**Chrome permissions and the features behind them in Claude in Chrome**

Claude in Chrome, the Google Chrome extension available on paid Claude plans, asks for a set of permissions that you must grant in order to install and use it. Four of them show how each permission maps to something Claude does.

The `downloads` permission concerns files. It lets Claude download files from websites and open them when you ask it to save or work with files as part of an automated workflow.

The `unlimitedStorage` permission concerns local data. Chrome sets normal limits on how much an extension may store, and this permission lets Claude keep more data locally than those limits allow. Complex instructions for a detailed workflow are an example of such data.

The `tabGroups` permission lets Claude organize the tabs it opens into a separate group with a different color. That designated group is also the way to use multi-tab functionality. When you drag tabs into it, Claude can view and interact with all the grouped tabs at once, which removes the need to switch between tabs by hand while compiling information.

The `alarms` permission lets Claude run scheduled tasks at times you choose. Scheduled tasks are recurring browser tasks that run automatically on a daily, weekly, monthly, or annual basis. A shortcut, meaning a saved prompt or workflow, is scheduled by clicking the clock icon in the upper right corner of the extension panel.

These four are only part of the required list, which also includes permissions such as `sidePanel`, `scripting`, and `debugger`.